**The first `sshConfigs` entry when local Code sessions are off**

The first entry in `sshConfigs`, the list of pre-configured SSH connections, matters when an administrator turns off local Code sessions in Claude Desktop. Claude Desktop picks that entry for any user who has neither selected a connection nor added one in the app. It should therefore be an allowed host that every affected user can use. In the ordering, entries from Claude Code are placed ahead of entries from the Claude Desktop configuration.